**Q: How does Headstart work on whole codebases in Claude when its clients are strict about their data?**

The team uses Claude's projects feature. According to Anthropic's case study on Headstart, an AI-native software development company, the projects feature lets the team work with entire codebases while maintaining the security its clients require. Those clients include enterprises in industries like healthcare and financial services, for whom data privacy is paramount. The case study says this pairing of powerful features and trust has made Claude indispensable to Headstart's workflow.